**Q: How do I choose between browser and broker sign-in for the model backend in Claude Desktop? We use a gateway in one team and Vertex in another.**

Claude Desktop v1.25927.0 (2026-08-04) added an enum key for each case. `inferenceGatewayOidcAuthFlow` sets the gateway sign-in flow, and `inferenceVertexWorkforceAuthFlow` sets the Workforce Identity sign-in flow for your Vertex team.

Those are the MDM names for plist or registry deployment. In JSON, for a local file or a bootstrap server, the setting is written as `inference.credential.authFlow`, and its value is either `browser` or `broker`:

```json
{
  "inference": {
    "credential": {
      "authFlow": "<browser|broker>"
    }
  }
}
```